Customer-owned storage, part of the Enterprise Frontier Safeguards (EFS) beta, keeps a workspace's Sealed Safety Data in a bucket in your own cloud account. Leaving a Google Cloud bucket takes three stages, and doing them out of sequence can lose data:

1. Take every workspace off the bucket.
2. Confirm that new objects no longer arrive.
3. Stop any pipeline from applying the Terraform setup file, talk to your Anthropic account team, wait until they confirm that Anthropic has stopped using the bucket, and then remove only Anthropic's grants.